**Q: Our platform team owns the engineering standards, but each agent run also needs somewhere to jot down what it learns. How would you lay that out in Claude Managed Agents memory?**

Use two memory stores. Put the standards in one store and attach it to all your sessions with `access` set to `read_only`. Give each session a separate store of its own, attached as `read_write`, for whatever the agent learns. The same shared, read-only pattern suits conventions and domain knowledge.

Splitting by owner or access rule is the main reason to attach several stores. A single session supports a maximum of 8, so this layout leaves room for six more. Memory stores are in beta, and all of them must be listed in `resources` at session creation.